`--certificate-identity-regexp` is the cosign option that carries the signing identity when you verify a Claude Enterprise MCP tunnel release. Should that identity change, the MCP tunnel releases page gives the new value. Use the same page for the chart version and the three digests, each of which starts with `sha256:`. Don't take them from the registry, because older signed releases pass the signature check too.